**Is "refusing to start" a bad image or a crash?**

*My self-hosted Claude Managed Agents sandbox on Kubernetes logs `refusing to start: this pod can still reach` and an IP. Should I rebuild the image?*

Look at the network instead. The `worker` container writes that line when a startup check connects to an address that should be blocked, and the address shown is your lead. Three causes are common:

- The network plugin isn't enforcing policies for that address's IP version. IPv6 needs enforcement too.
- One of your network policies or host firewall rules opens the address. Exclude sandboxes from it.
- The address is a node's DNS server. Turn off NodeLocal DNSCache or LocalDNS on Azure Kubernetes Service, and update any `gke.dns` value in `cma-values.yaml`.